**Time limit of a `.catch` handler in Claude Code mods**

The `.catch` handler, the error handler attached to a Claude Code mod hook, runs under its own time limit, which is shorter than the hook's. The handler can fail too. If it throws or times out, Claude Code skips the hook as though no handler had been attached. For a guard hook that had not yet called `next`, the function that passes the event on, the command then proceeds as it would without the mod.